**Q: I've run agile teams for years. What sprint reporting does the Canopy build plan actually verify?**

Scenario 9 of prompts/canopy/BUILD_PLAN.md, in the archived anthropics/riv2025-long-horizon-coding-agent-demo repository, begins by taking a full sprint from creation to completion and then checks four views. Under Reports, the Burndown Chart for the completed sprint must show ideal versus actual lines, with details on hovering over data points. The Velocity Chart must include that sprint in its history, and both sprints after a second one is completed. The Sprint Report needs to list completed issues along with commitment versus completion stats. Finally, the recent activity on Canopy's dashboard (home) must show the sprint completion.